A Claude Enterprise member's spend starts over at 00:00 UTC on the first of every calendar month. That reset follows from the `monthly` window, which is the only recurring enforcement window that the Spend Limits API supports. The window appears in a field called `period`. Two values identify a spend limit: the scope that it applies to and this window, written as the pair `(scope, period)`. Although only `monthly` is supported, an integration should handle the `period` field as an open set of values.